`app_deauthorized` is the webhook event that the Zoom plugin's Marketplace Publishing & ISV Guide handles when a customer uninstalls a Zoom Marketplace app. The example handler reads `payload.account_id`, deletes that account's row from the `zoom_installations` table, and returns 200. Deleting the customer's other data per compliance requirements is marked as an optional step.

```javascript
if (event === 'app_deauthorized') {
  const accountId = payload.account_id;
  
  // Clean up customer data
  await db.query('DELETE FROM zoom_installations WHERE account_id = $1', [accountId]);
  
  // Optional: Delete customer data per compliance requirements
  await cleanupCustomerData(accountId);
  
  console.log(`App deauthorized for account: ${accountId}`);
}

res.status(200).send();
```